**One shared project for company knowledge in Claude**

To make company knowledge easier to access, Anthropic gives an organization a single shared project in Claude that carries the company's own name. Access is automatic for all members, but only once an admin has done the setup and connected the essential tools. Inside are simple steps for linking work apps and custom prompts that guide Claude's searches across them. This project is how Claude's enterprise search, introduced on October 16, 2025, reaches users.